Phase 3 of the agent playbook from Anthropic's forward deployed engineering (FDE) team is called "Build, evaluate, and prove it in production." In this phase the team builds an agent prototype, creates the evals (the evaluations that measure the agent), and hillclimbs the agent against them, meaning it improves the agent's results on those evals. The team also sets up production and runs the agent in production shadow mode, alongside the team that does the work today.